**Q: Are there just two agreement tools in the Lumin plugin for Claude? I want to be sure I'm not missing one.**

Yes, two is right. Among the 16 tools that the Lumin plugin lists on the Claude marketplace, the agreement tools are `lumin_post_agreement` and `lumin_get_agreement_file`, and no other tool has "agreement" in its name. Take care not to confuse `lumin_get_agreement_file` with the similarly named `lumin_get_signature_request_file`, which belongs to the plugin's signature-request tools. More broadly, the listing says that connecting Lumin to Claude lets you create agreements, send them for signature and track them through to completion.